Elif coordinates a rollout for a retail client whose IT team says the storage buckets are "all handed over". Two regions aren't live, though, and she wants to know whether a bucket is missing or is still being examined.

The `storage.status` map in the Claude API's Google-managed data controls, which cover customer-owned buckets for Claude on Google Cloud's Agent Platform, distinguishes the cases. A region with status `not_configured` has no bucket set. A region with status `pending` is verifying the configured bucket.

A `pending` status also includes `failed_checks`, the checks that the latest reported verification attempt failed. The array is empty when none has failed. Elif asks the client for a bucket where she sees `not_configured` and reviews `failed_checks` where she sees `pending`. The read is `GET /v1/user_profiles/{user_profile_id}/providers/google/data_controls`, in beta, with `anthropic-beta: google-managed-data-controls-2026-09-01`.